**Worked example: counting versions of one memory**

Anthropic's beta API for memory stores adds a memory version each time a memory changes. Suppose one memory goes through four steps:

1. The memory is created. This adds a version whose kind of change is `"created"`.
2. An update alters it. A second version appears, of the kind `"modified"`.
3. Another update is sent, but nothing in the memory changes. No version is added.
4. The memory is deleted. A further version records this as `"deleted"`.

Four steps yield three versions, since an update that changes nothing gives the memory no new version.

To look at any one of the three, such as the version from step 2, a client retrieves it using the store's ID and that version's ID:

```
GET /v1/memory_stores/{memory_store_id}/memory_versions/{memory_version_id}
```

Redacting that same version uses the same two IDs. The method becomes `POST`, and the path gains a `/redact` ending:

```
POST /v1/memory_stores/{memory_store_id}/memory_versions/{memory_version_id}/redact
```

One caution applies when working out who was behind an operation. The API's `BetaManagedAgentsActor` type identifies who performed an operation, and it is captured when that operation takes place and is not updated later. If a session performed an operation and was deleted afterwards, the recorded actor would still carry the deleted session's ID. The same holds for a user, a service account or an API key that has been deleted since it acted.